A podcast-hosting platform receives a heavy stream of tickets, and its budget makes a small token count per request crucial. The developer wants to send Claude less text for each routing decision but has been trimming by guesswork.

Prompt efficiency turns the guesswork into a test. This criterion applies in situations where minimizing token count is crucial, and it assesses how well Claude performs with minimal context. The method is to measure routing accuracy while varying the amount of context provided.

The developer runs the same historical tickets through the router in several forms, for instance the full message, a shortened message, and only the ticket title with a brief description. The goal is at least 90 percent accuracy from just the title and brief description. Comparing the runs shows how much accuracy each cut costs before any trimming goes into production.